`oci://us-docker.pkg.dev/anthropic-public-registry/charts/tunnel` is the registry location of the Helm chart that deploys a Claude Enterprise MCP tunnel stack. Helm commands such as `helm template` and `helm install` append a version and a digest to it:

```text
oci://us-docker.pkg.dev/anthropic-public-registry/charts/tunnel:<chart-version>@<chart-digest>
```

Fill both placeholders with the values that you verified. After the deployment, write the version and the digest down beside `values.yaml`, since each later change needs them.